Counting every succeeded entry of a Claude API Message Batch as a usable answer can overstate the total. In the Ruby SDK, a reply that was refused or that was cut off still has the result type `:succeeded`. Telling these apart from complete replies takes a second check, on the message's `stop_reason`. This tally shows how the succeeded results ended.

```ruby
counts = Hash.new(0)
client.messages.batches.results_streaming(batch.id).each do |entry|
  result = entry.result
  counts[result.message.stop_reason] += 1 if result.type == :succeeded
end
```